# Decision guide: Amazon Bedrock or Claude Platform on AWS for Claude Code

AWS customers have two distinct ways to run Claude Code. With Amazon Bedrock you use Claude models from the Bedrock model catalog and set `CLAUDE_CODE_USE_BEDROCK`. The Mantle endpoint, set with `CLAUDE_CODE_USE_MANTLE`, follows the Bedrock answers below. With Claude Platform on AWS you bought Claude through AWS Marketplace but call the Anthropic API, and you set `CLAUDE_CODE_USE_ANTHROPIC_AWS`.

**If you need web search in the CLI,** choose Claude Platform on AWS. Bedrock does not offer it.

**If your pipeline runs on GitHub Actions,** choose Bedrock. Claude Code GitHub Actions does not work with Claude Platform on AWS. Teams on GitLab CI/CD can pick either, because that integration works on every provider.

**If you want fast mode,** neither AWS offering provides it. Fast mode is available on a Claude subscription (Owner-enabled on Team and Enterprise), on the Anthropic Console (Opus 5 needs provisioning), and with conditions on both Google Cloud offerings.

**If you rely on Advisor,** it works on Claude Platform on AWS with Claude Code v2.1.300 or later and does not work on Bedrock. Give this little weight in a long-term choice, since Advisor is deprecated and turns off starting in January 2027.

**If the parent conversation runs Fable,** the two offerings behave alike: the built-in Explore subagent also runs on Fable. Calling the Anthropic API through Claude Platform on AWS does not change that. Explore runs on Opus under a Fable parent only with a Claude subscription, an Anthropic Console account, or an LLM gateway reached through `ANTHROPIC_BASE_URL`.